**Q: Is `claude-plugins-official` the only official Claude Code plugin marketplace name? I've seen `life-sciences` too.**

It's one of fourteen, and `life-sciences` is another. The official tier of Claude Code plugin marketplaces is made up of these names:

- `claude-plugins-official`
- `claude-code-marketplace`
- `claude-code-plugins`
- `anthropic-marketplace`
- `anthropic-plugins`
- `agent-skills`
- `anthropic-agent-skills`
- `life-sciences`
- `knowledge-work-plugins`
- `claude-for-legal`
- `claude-for-financial-services`
- `financial-services-plugins`
- `first-party-plugins`
- `claude-tag-plugins`

Claude Code accepts these names for marketplaces sourced from `github.com/anthropics/` repositories. An official name still doesn't reveal what an individual plugin does, so review a plugin from any of them before you install it.